**Push notifications as future work in SEP-1686**

Push notifications for task state changes, meaning messages initiated by the server, were not part of the design in SEP-1686, the Model Context Protocol (MCP) tasks proposal created 2025-10-20. The proposal concentrated on client-driven polling and named push notifications only as future work. It saw them as particularly valuable for operations lasting hours or longer, where polling continuously becomes impractical. SEP-1686 is retained as a historical record, and the current MCP specification is authoritative on what the protocol requires.